**Skipping permission prompts in Claude for Government**

Claude for Microsoft 365 calls it **Skip all permissions**, and Claude Code calls it bypass-permissions mode; both skip permission prompts, and Claude for Government sets them to **Blocked** by default. One setting controls them, under certain conditions. Claude Code is covered where the agency has its **Claude Code** section, Claude for Microsoft 365 where the **Microsoft 365 features** card is present, and Claude Desktop from version 1.46388.1. Administrators find it on the **Config** page under Integrations, labeled **Bypass-permissions mode**.